Sending a screenshot with a written question and getting a written answer back fits the input and output types "text and images → text". Claude Mythos 5.1 (`claude-mythos-5-1`, for verified organizations) has exactly that profile. If the question concerns events from late 2026, they fall after both of the model's cutoffs, since training data and reliable knowledge each end at June 2026.